A warehouse inventory agent checks stock at three sites in one round. Its loop sends each tool result as a separate user message and inserts a short-lived reminder after the first one. The Claude API rejects the request with a 400 error.

The reminder is a turn-scoped system message (`role: "system"`, `clear_at: "next_user_message"`, beta header `mid-conversation-system-clear-at-2026-08-21`). It obeys the placement rules for system messages that carry content, both while it renders and after a later user message has cleared it. A `user` message directly after it causes the 400; an `assistant` turn has to come between the two.

Arrange each round this way:

1. The assistant turn with its three `tool_use` blocks.
2. One user message holding all three `tool_result` blocks.
3. The reminder, or several reminders.
4. The next assistant turn, or the end of the array.

Only after that assistant turn does another user message follow.